**Finding the cause of `Authentication failed`**

An AWS workload that exchanges its identity token for Claude API access through Workload Identity Federation may get back a `401` `authentication_error` saying only `Authentication failed`. That response is opaque and does not explain the denial. The reason is shown in the Claude Console instead: open `https://platform.claude.com/keys/workload-identity?tab=history`, the authentication history page, and read the deny reason there.